**Q: I put "don't overthink, keep your reasoning brief" in my system prompt for Claude Sonnet 5.5, and it still seems to think a lot. Is there better wording I should try?**

Wording is the wrong lever here. Telling Claude Sonnet 5.5 in the system prompt to think less doesn't reliably cut its thinking. Lower the effort level instead, since effort is the Claude API's main control for how much this model thinks.

One trade-off applies if you drop all the way down. At `low` effort, Claude Sonnet 5.5 keeps its thinking short, and in agentic work it can skip verifying a change it has made. If your agent edits code at `low`, keep in mind that an edit may not have been checked.